A freelancer opens a client's repository in Claude Code with the sandbox on and wonders whether viewing changes will run whatever that repository's git config names. In the bundled build of the diff mod, the `/diff` pane plugin, every git command that may read the working tree first switches off the filter drivers named in the repository's own config.

The protection applies where:

- the sandbox is on, is asked for in any settings tier, or ran this session;
- scrub mode is active;
- the cloud, a runner other than the self-hosted runner, or Remote Control started the session;
- Desktop withholds the folder's settings;
- a settings file in any tier can't be read.

The freelancer's session meets the first condition. A kill switch in the bundled build turns this protection off, and git then runs the repository's filter drivers.